# `law-student` and `legal-clinic` compared

Anthropic's Claude for Legal repository groups two plugins under learning and practice. One serves a student who is studying, and the other serves a law school clinic with professors, students and clients.

**Purpose.** The README calls `law-student` "learning mode, not answer mode" and says it never writes the answer for the student. In `legal-clinic`, a supervisor guide exists per practice area and carries a pedagogy posture with three settings: assist, guide or teach. The README says the clinic plugin is built within ABA Formal Op. 512.

**What `law-student` offers.** Its tools are Socratic drilling, case briefing, outline building, IRAC grading, cold-call prep, flashcards, bar prep, exam forecasting and study planning.

**What `legal-clinic` offers.** It starts with professor setup and a student semester ramp. For client matters it has structured intake with cross-area issue spotting, deadline tracking with malpractice-aware caution, memo scaffolds, and client letters in routine and plain-language forms. Semester handoffs are also covered.

**Research connectors in common.** Connectors are MCP servers that wire Claude to outside systems, and both plugins use the same two for research. CourtListener supplies federal dockets and opinions and is public, with an optional API key. Descrybe does case law research and summarization and needs a customer subscription. Both also serve `ip-legal`, and CourtListener serves `litigation-legal` too. The README advises connecting a research tool first in any plugin; the connectors ship already configured and are authorized once.

**A connector only the clinic has.** Courtroom5, which provides a self-represented litigant workflow, is listed for `legal-clinic` alone and requires a customer subscription.